A tools engineer named Marcus works in a project folder that is not a git repository. His team has its own script for creating worktrees, the separate working copies that agents use, and it is wired into Claude Code as a WorktreeCreate hook. He had assumed that Claude Code's `/batch` command was closed to him without git.

That limit was lifted in Claude Code 2.1.281 on September 23, 2026. The release improved `/batch` so that it could run where a WorktreeCreate hook supplies the agents' worktrees, while before it ran only inside a git repository. For Marcus, the condition is already met: his WorktreeCreate hook provides the worktrees. He confirms with `claude --version` that he has 2.1.281 or newer and then runs `/batch` from his project folder.